To cut off one external service that a Cowork plugin reaches, disconnect that connector by itself on the **Connectors** tab, where it can also be connected again. Switching off everything the plugin provides is a different action. Open the installed plugin, which shows its skills, connectors, agents, and hooks, and select **Disable plugin**.